**Q: How many model calls per ticket does the Cookbook's routing workflow make? And can I ship it as is?**

Two calls per input. In the Python `route()` function of the Claude Cookbook's "Basic workflows" notebook (December 19, 2024), the first call classifies the input and explains its reasoning; the second answers using the specialist prompt for the chosen route:

```python
route_response = llm_call(selector_prompt)
reasoning = extract_xml(route_response, "reasoning")
route_key = extract_xml(route_response, "selection").strip().lower()

selected_prompt = routes[route_key]
return llm_call(f"{selected_prompt}\nInput: {input}")
```

`selector_prompt` asks for `<reasoning>` and `<selection>` XML tags, `routes` maps route names to prompts, and `llm_call` and `extract_xml` come from the notebook's `util` module.

As for shipping: the notebook's workflows are sample implementations meant to demonstrate core concepts, not production code.